**When Claude can't be made quieter for the whole group**

Owen, a construction project lead, shares a Slack message with his estimator, an outside architect who joined as a Slack guest, and Claude. He asks Claude to stop answering unless someone tags it, but the change doesn't go through.

Claude Tag can normally switch a group DM, a Slack direct message among several people, to mention-only replies. It can't make that change in two cases:

- **Channel-only access.** A guest is in the group DM, and Claude runs there with channel-only access.
- **Blocked member edits.** An admin set **Channel member edits** to **Block** for the workspace or the organization.

Owen's architect makes the first case worth checking, and the second depends on his admin's setting. A separate option exists for a single thread: sending `@Claude !mute` in a thread that started with an `@Claude` mention quiets Claude in that thread.